If the beta Access Transparency transparency log gets smaller, or cannot show that it extends the checkpoint you saved, Anthropic's verifier outputs both checkpoints plus the proof, so the evidence stands on its own. The same failure status covers a mismatched origin, a checkpoint not validly signed by every built-in key, a badly formed signed note (a root hash of other than 32 bytes, for instance), and conflicting root hashes signed for an identical tree size. In each case `axt-verify` exits with `1`.